Marta, an employment lawyer, worries that a skill shared by another practitioner might lean on a statute summary written long ago, and she wants a prompt to recheck such material. The Legal Builder Hub plugin, in the anthropics/claude-for-legal GitHub repository, raises this during setup. Its cold-start-interview skill, run as `/legal-builder-hub:cold-start-interview`, tells Claude to ask a freshness-reminder question after the allowlist and deployment-context questions and before the five profile questions. The question begins: "When a community skill bundles reference material — regulations, statutes, procedural templates — how long should it be trusted before I remind you to verify it's still current?" The same prompt notes that 6 months is a common default for regulatory content and 12 months for procedural or stylistic content, and suggests a tighter setting for anyone working in a fast-moving area. Marta's answer sets how long bundled material goes before a reminder.